**`timeout_error`, `thread_limit_error`, and `unknown_error`**

These are error types in the `result` of a workflow run, the execution of an agent-written multi-agent program in Claude Managed Agents (beta). `timeout_error` means the run reached its lifetime limit. `thread_limit_error` means it went over its limit on the agents that a workflow starts. `unknown_error` means the server couldn't continue the run, or the run went over one of the server's other limits on workflows. An error result has this shape:

```json
{"type": "error", "error": {"type": "timeout_error", "message": "..."}}
```